**How the quiet-agent example detects silence**

The example "Reminding a quiet agent to send progress updates" detects a quiet agent by counting. The application tallies silent tool-calling steps, meaning steps in which Claude wrote no progress update. A progress update is the short note, in beta on the Claude API, that models such as Claude Opus 5.5 and Claude Sonnet 5.6 write as a `thinking` block before a tool call. Since these models can skip any update, silent steps do occur. The count leads to a reminder asking Claude for an update.